Reading data across all of a company's enrolled Claude organizations is possible with a single key, and deleting that data is possible too when the key carries the delete scope. The keys with this reach are Compliance API keys created at the parent organization, the top level that centralized management places above the individual organizations.